Someone on Max who wants a larger Claude API allowance in the middle of a billing cycle doesn't have to wait for the next cycle to see more credit. Moving up a tier delivers prorated credits immediately, and every billing cycle afterward delivers $200 in place of the $100 that Max provides. That is the rule for monthly API credits on the Claude Platform when upgrading from the Max plan to the Ultra plan.